`org_domain_add_initiated`, `org_domain_verified` and `org_domain_removed` are Claude Compliance API activity types for organization domains, meaning respectively that verification was initiated, the domain was verified, and the domain was removed. Three more types cover admin actions on organization discoverability: `org_discoverability_enabled`, `org_discoverability_disabled` and `org_discoverability_settings_updated`. All six work as values of `activity_types[]` on `GET /v1/compliance/activities`.